A video effects programmer plans to process the unrendered camera frames, shared screens and sound in his Windows app. He asks whether one startup setting controls memory handling for all three streams, and where a sound file for testing speakers goes.

In the Zoom Video SDK for Windows, the initialization structure `ZoomVideoSDKInitParams` has a separate `ZoomVideoSDKRawDataMemoryMode` field for each kind of raw data, so video, share and audio are set individually. The boolean `enableIndirectRawdata` covers indirect raw data access. `extendParams` points to a `ZoomVideoSDKExtendParams` structure, which includes `speakerTestFilePath`.

```cpp
ZoomVideoSDKRawDataMemoryMode videoRawDataMemoryMode;
ZoomVideoSDKRawDataMemoryMode shareRawDataMemoryMode;
ZoomVideoSDKRawDataMemoryMode audioRawDataMemoryMode;
bool enableIndirectRawdata;
ZoomVideoSDKExtendParams* extendParams;
```

These fields are documented in the Windows API reference of the partner-built Zoom plugin, which lives in Anthropic's knowledge-work-plugins repository on GitHub.